Schema classes in the Claude Java SDK are the classes passed to `outputConfig()` so that the SDK can derive a JSON schema for structured outputs, which make Claude's response follow that schema. They have a declaration rule: each must be either a top-level class or a `static` nested class. The following declaration uses the nested form.

```java
static class ContactInfo {
    public String name;
    public String email;
    public String plan_interest;
    public boolean demo_requested;
}
```